A landscape gardener spends most of the day with muddy gloves and a phone in a chest pocket. Between jobs she wants to ask Claude about planting schedules for a client's shaded border, but thumbing out a long question on a small screen keeps going wrong, and she gives up halfway.

Dictation on Claude Mobile fits her situation. It is the feature in Claude for iOS and Claude for Android that lets a person speak a prompt rather than type it. She opens the app, starts a new chat, taps the microphone icon on the right side of the chat input field, and says her question aloud. A tap on the arrow icon sends it. Her words show up as text in the chat, and Claude answers in writing. Any Claude plan includes it, with languages other than English in beta.